The Notion connector's listing in the Claude marketplace includes a key feature titled "Keep projects moving." Under that title, the listing names three actions on Notion databases: creating tasks, updating statuses and adding notes. It says that all three can be done directly from chat, once the Notion workspace has been connected to Claude through the connector.